`expires_at`, the expiry field on a Claude Files API file, depends on whether a request carries the old beta header. Called through `client.files` with no header, the API returns `null` in this field for a file that has no expiry. Requests that send `files-api-2025-04-14` receive the field only when an expiry was set. The header-free form, available in TypeScript SDK 0.119.0 or later, is the one to use.

```typescript
const uploaded = await client.files.upload({
  file: await toFile(fs.createReadStream("report.pdf"), undefined, {
    type: "application/pdf",
  }),
});
console.log(uploaded.expires_at); // null
```